**The `evals/` directory**

`evals/` is the default eval directory of a Claude Code plugin, and everything in a suite for `claude plugin eval` (v2.1.269 or later) lives under it unless you configured another location. Each test case gets its own directory. A directory counts as a case when it holds a `prompt.md` or a `case.yaml`. To group cases, nest them under a directory that isn't itself a case.

```text
evals/
└── <case>/
    ├── prompt.md
    └── case.yaml    # optional
```